Results get cut off at the requested number, not split into pages of that size, when the `ant` CLI lists an Anthropic organization's members, invites, workspaces, workspace members or API keys through the Claude Admin API. The flag responsible is `--limit`, as in `ant beta:organization:users list --limit 10`. Habits from elsewhere in the CLI can mislead here. Most `ant` list commands split the two jobs, giving page size to `--limit` and the overall cap to `--max-items`, and these five `ant beta:organization` lists are the exception.